**Review sign-in failures** is a tenant-level check on the Readiness page in the Claude for Government tenant admin portal. Its unfinished state means that people tried to sign in and were turned away. Clearing it is up to the tenant administrator rather than Anthropic, and the place to do it is under **Unplaced users**.